A nightly export job at an insurance broker pulls the company's Claude course sign-ups twenty at a time, then re-sorts them in memory to put the oldest first. The developer wants fewer requests and less sorting code.

The Admin API endpoint for Claude Academy enrollments handles both through optional parameters. The `order_by` parameter picks the sort field, either `created_at` (the default) or `updated_at`. The `order` parameter picks the direction, either `desc` (the default) or `asc`. The `limit` parameter sets how many enrollments a page holds, from 1 to 1,000, and its default of 20 explains the small batches.

This request returns the earliest enrollments first, in the largest pages allowed:

```
GET /v1/organizations/academy/enrollments?order_by=created_at&order=asc&limit=1000
```

With no parameters, the endpoint returns the 20 most recently created enrollments on the first page.